**Sharing Claude Code configuration with teammates through git**

To give everyone on a git project the same Claude Code rules, skills, subagents and project settings, put those files under version control along with the code. Leave out anything personal. In practice this means that most of the project's `.claude/` directory gets committed, while a file such as `settings.local.json`, holding your own settings for that project, stays uncommitted.